A pub-quiz organizer's app prints an answer sheet for the host, and one line reads just "C". The developer sent Claude Opus 4.5 the question "What is Latin for ant? (A) Apoidea, (B) Rhopalocera, (C) Formicidae" followed by a final `assistant` message, `The answer is (`, and assumed those words would be echoed.

That final message is a prefill, and the Messages API never repeats it. The response's `text` carries only what Claude wrote afterward, here `C`. The app rebuilds the whole string in Python, where `message` is the response:

```python
prefill = "The answer is ("
text = next(b.text for b in message.content if b.type == "text")
print(prefill + text)  # The answer is (C
```

Prefills work only on Claude 4.5 and earlier models that aren't retired on the platform in use. Claude Opus 4.5 is deprecated on Anthropic-operated platforms.